A news aggregator summarizes articles all day on Claude Opus 5, and its traffic has always fit within what the Claude API allows. The developer assumes the same volume will fit after this edit:

```python
model = "claude-opus-5"  # Before
model = "claude-fable-5-2"  # After
```

That assumption needs checking against the organization's rate limits. Claude Fable 5.2 has its own rate limit, separate from the one for Claude Opus 5, and its token limits are lower at each tier. Headroom seen on Claude Opus 5 therefore doesn't show how much room the workload will have on the new model.

The developer looks up the Claude Fable 5.2 limits for the organization's tier and compares them with the summarizer's token volume before any production traffic moves.